Two streams are involved when C# code stores binary content from the Claude API: a source that holds the response content and a destination that receives it. The destination can be any .NET `Stream`; a local file opened through `System.IO` is one choice. Given `response`, the `HttpResponse` from a binary method of the Anthropic C# SDK such as `client.Files.Download`, and a `path` string:

```csharp
using var fileStream = File.Open(path, FileMode.Create);
using var contentStream = await response.ReadAsStream();
await contentStream.CopyToAsync(fileStream);
```

`CopyToAsync` fills the destination, and the source stream comes from `ReadAsStream()`.